The monorepo that Ingrid inherited at a furniture retailer holds years of services, and she needs to start looking for security holes somewhere. Her first idea was to copy subfolders into a separate directory and check them piece by piece.

With the Claude Security plugin in Claude Code, a large repository can be scanned one area at a time in place of the whole tree. Ingrid runs `/claude-security` and picks **Scan codebase**. The plugin reads the repository and offers the whole repository or focused scopes, such as the API layer or the authentication code. She picks authentication, and the run sizes itself to that choice.

Afterward, the report's coverage section tells her what was examined and what wasn't. She can run another scan on a different area, such as the API layer, at any time.